An operations manager has attached a dozen skills to Claude Tag for her company's Slack channels. Months later she wants to know which ones Claude actually runs and which could be removed because nobody triggers them.

The Claude Code 2.1.311 changelog lists an addition for this: a Skills view in Claude Tag analytics. It shows how often Claude runs each attached skill in Slack channels and which skills go unused. Admin settings also gained Usage links. She opens Claude Tag analytics, goes to the Skills view, and reads the run counts per skill along with the list of unused ones before deciding which skills to keep attached.